Splitting one message into two looked like a neat trick to the developer of a wedding-planning app. Claude had started a venue availability search as an async tool call, answered first with `status: "running"`. A couple's screenshot of a seating chart was placed ahead of the search's later `tool_result`, and the request failed. The developer moved the screenshot into a separate `user` message just before the result and got the same 400: `` `tool_result` blocks must come before other content ``.

The split changes nothing because the Claude Messages API merges consecutive `user` messages. Text or an image in the `user` message directly before a late result (a result that follows an earlier one for the same call) still counts as coming before it. A separate preceding message is no way around the error. What works is moving the screenshot after the results, or dropping it if Claude doesn't need it.